**Q: I keep second-guessing which Claude model to use for different jobs, and how much effort to set. Someone mentioned a plugin called ModelMancer. Is that what it's for?**

Yes, that is the problem ModelMancer sets out to handle. It is a plugin listed in the Claude marketplace, and its listing describes it this way: "Picks the right Claude model and effort for every task and helper agent: best quality at the lowest cost, learning from your outcomes." By that description, the plugin makes the model and effort choice for each task and also for each helper agent, it aims for the best quality at the lowest cost, and it learns from the results you get. These are the claims of the plugin's own listing.